`recording-change` is the Zoom Video SDK for Web event that reports changes in recording state. It is registered on the SDK client with `client.on`, and `payload.state` is 'Recording', 'Paused' or 'Stopped'. The Zoom plugin's recording guide maps each state to an indicator function in the app's interface:

```javascript
client.on('recording-change', (payload) => {
  const { state } = payload;
  
  switch (state) {
    case 'Recording':
      showRecordingIndicator();
      break;
    case 'Paused':
      showPausedIndicator();
      break;
    case 'Stopped':
      hideRecordingIndicator();
      break;
  }
});
```